**What a Cowork bank reconciliation returns**

Claude Cowork's response to a bank reconciliation request has three parts: the reconciliation logic, the specific discrepancies found, and correctly formatted journal entries ready for review. In a sample run on a January 2024 checking account statement, the discrepancies included a bank fee not recorded ($35.00), missing interest income ($12.45) and a duplicate payment ($234.00). The 13 journal entries prepared in that run all balanced and used the IDs from the user's chart of accounts.